# Troubleshooting: the report agent's reply is not clean JSON

**Applies to:** the report step of the Claude Cookbook's vulnerability detection agent (April 22, 2026), built with the Claude Agent SDK for Python on `claude-opus-4-7`.

**Symptom:** the reply fails `json.loads`, or it parses with a key missing.

**Check the prompt.** It should include the schema via `json.dumps(REPORT_SCHEMA, indent=2)`, then the triaged findings, and it should demand strict JSON only, with no surrounding prose and no code fences.

**Check the options.** The step only reformats text already in its prompt, so it gets an empty tool list and no `cwd`. `ENGAGEMENT_CONTEXT` is the block that records the assessment's scope.

```python
report_options = ClaudeAgentOptions(
    model=MODEL_NAME,
    system_prompt={"type": "preset", "preset": "claude_code", "append": ENGAGEMENT_CONTEXT},
    allowed_tools=[],
)
```

**Parse defensively.** The cookbook handles a fence even though its prompt forbids one. Here `report_json` is the text that the report `query()` returned.

````python
raw = report_json.strip()
if raw.startswith("```"):
    raw = raw.split("\n", 1)[1].rsplit("```", 1)[0]
try:
    report = json.loads(raw)
except json.JSONDecodeError as e:
    print(f"[report agent did not return clean JSON: {e}]\n")
    print(raw)
else:
    print(json.dumps(report, indent=2))
````

The `split` discards the opening fence line and the `rsplit` cuts the closing fence. On a decode error, the raw text is printed so that you can see what came back.

**If a key is missing,** confirm that the schema names every key in `required` and gives nullable fields the type `["string", "null"]`. That pairing tells the model to keep each field and write `null` for "not applicable" instead of guessing whether to omit it.

**For production,** note that `json.loads` only tests syntax. Validate the parsed report with `jsonschema` and retry on failure.